**Checking an inventory of model IDs**

Years of projects have left a digital agency with client agents pinned to many Claude versions. Before offering mid-task guidance from a stronger model, its lead developer checks which IDs qualify.

The Claude advisor tool (beta, header `advisor-tool-2026-03-01`) pairs a faster executor model with a higher-intelligence advisor model. Its supported models are:

- **Haiku:** `claude-haiku-5-5`, `claude-haiku-4-5-20251001`
- **Sonnet:** `claude-sonnet-5-6`, `claude-sonnet-5-5`, `claude-sonnet-5`, `claude-sonnet-4-6`
- **Opus:** `claude-opus-5-6`, `claude-opus-5-5`, `claude-opus-5`, `claude-opus-4-8`, `claude-opus-4-7`, `claude-opus-4-6`
- **Mythos:** `claude-mythos-5-2`, `claude-mythos-5-1`, `claude-mythos-5`, `claude-mythos-preview`
- **Fable:** `claude-fable-5-2`, `claude-fable-5-1`, `claude-fable-5`

Appearing on this list is not enough for a given combination: the executor, set as the request's top-level `model`, and the advisor, set as `model` in the `advisor_20260301` tool entry, must also form a valid pair. `claude-sonnet-5` with `claude-opus-5-6` is one such pair.